# True or false: five claims about compaction in the Claude API

Compaction replaces a conversation's older turns with a summary. The Claude API offers it in two beta forms, on demand and at a token threshold, and a developer can also run a summarizer of their own. Judge each claim before reading the answer.

**1. Compaction on demand needs no beta header.**
False. It requires `compact-2026-09-04`, together with the top-level `compaction` parameter. The option with no header or parameter is your own summarizer, where you write the summarization call, its prompt and the history rewrite, and send the summary as your own message.

**2. An application using message threads can adopt compaction on demand.**
False. On-demand compaction isn't available with threads.

**3. All three approaches can summarize in the background.**
False. Compaction on demand can: work continues during the summary request, and the block is swapped in once it arrives. Your own summarizer can too, in your code. Threshold compaction can't, because it executes within the request that reaches the threshold.

**4. On a model with preserved thinking, threshold compaction gives two ways to deal with thinking in reinserted turns.**
True. That thinking isn't kept, so you strip it yourself or let the API discard it through `prefix_mismatch_behavior: "drop_block"`.

**5. A homemade summarizer that retains recent turns also retains their thinking on such models.**
False. The turns can stay verbatim, but their thinking fails the prefix check. Your own summarizer is the right choice when you already run one and its summary replaces the whole history.